Players of a mobile crossword game ask for hints at every hour, from every continent, and the studio's only demand is that hints keep arriving. Nobody on the project has rules about where traffic travels. The backend calls Claude through Amazon Bedrock's `bedrock-runtime` endpoint, and the developer must pick between its two endpoint types.

The global endpoint fits, and it is the recommended option. It dynamically sends each request to a region that has capacity available, which gives maximum availability and uptime, and it works best for applications whose data residency is flexible. Adding `global.` to the base model ID turns it on, as in `global.anthropic.claude-opus-4-6-v1`.

The answer changes when data residency or compliance requirements apply. Those call for a regional (CRIS) endpoint, which guarantees routing through specific geographic regions and is selected with a geography prefix such as `us.`.